Reducing system prompt context and complexity is the reason Anthropic gives for switching off Claude Code customizations that are not currently in use. A user turns a bundle on when a task calls for its particular capabilities and turns it off again when those capabilities aren't required. This on-and-off behavior is part of the design of Claude Code plugins, the installable collections of slash commands, agents, Model Context Protocol (MCP) servers, and hooks.